An operations lead at a wealth advisory firm is writing an internal guide to the data connections her colleagues use with Claude. For the financial data connection, she wants to state how many functions it offers and how staff can recognize them by name.

The FactSet AI-Ready Data listing in the Claude marketplace names 24 tools, which are the means by which FactSet's financial data and analytics connect to Claude. All 24 names start with the same prefix, "FactSet_", followed by a label. Two examples are FactSet_GlobalPrices and FactSet_Fundamentals. Her guide can therefore give a count of 24 and one naming rule: each tool in the FactSet AI-Ready Data listing carries the "FactSet_" prefix.